**Q: We send CI results and outage alerts to Zoom Team Chat. Is there a layout that works for both?**

The Zoom plugin's message card reference has sample build and error notification cards that share one pattern: a `head` title, a `section` holding a status message with a colored sidebar, a `fields` block of details, and an `actions` row of buttons. The build sample uses green (`#10b981`), and the error sample uses red (`#ef4444`). Both include a View Logs button. This is a shortened build card:

```javascript
{
  "content": {
    "head": { "text": "Build #123 Complete" },
    "body": [
      {
        "type": "section",
        "sidebar_color": "#10b981",
        "sections": [
          { "type": "message", "text": "✅ Build completed successfully" }
        ]
      },
      { "type": "fields", "items": [{ "key": "Branch", "value": "main" }] },
      {
        "type": "actions",
        "items": [
          { "text": "View Logs", "value": "view_logs", "style": "Primary" }
        ]
      }
    ]
  }
}
```